Some GoHighLevel requests have nothing to do with contacts and match none of the other installed skills. For those cases, the Contact Manager for GoHighLevel plugin, which MakeBox AI lists in the Claude marketplace, includes a skill that can read or change the other parts of GoHighLevel and display all that MakeBox is able to do in them. It is named `more-gohighlevel-tools`.